`claude-opus-5-5` (Claude Opus 5.5) returned a 400 error for four request settings at its September 22, 2026 launch. Two concerned thinking, which can't be disabled on this model:

```
thinking: {"type": "disabled"}
thinking: {"type": "enabled", ...}
```

The other two were the `tool_choice` types `any` and `tool`, which fail the same way on Claude Fable 5.1. A working request omits the `thinking` field, sets thinking depth through the effort parameter, and uses `tool_choice` type `auto` with strict tool use.